An office operations manager notices the AI helper inside his team's workplace chat app. He wants to know what model runs it and whether employees anywhere use it enough to save real time.

In Slack, that helper is Slackbot, the AI assistant built into the app, and Claude powers it. Anthropic's Salesforce case study, originally published Oct 26 2026, reported that 99% of Salesforce employees used Slackbot. It said Slackbot was driving an estimated 8.1 million hours of annualized productivity gains, up more than 2x quarter over quarter.

The manager should read the hours figure with its qualifiers. It is an estimate, and it is annualized, meaning expressed as a yearly rate. The growth of more than 2x compares one quarter with the one before. The 99% adoption figure describes Salesforce's own workforce.